Both `budget` (the per-run spending cap) and `async_tools` (the switch for async tools) are copied from a Claude Managed Agents (beta) scheduled deployment into each session at the moment the session starts. Updating either field on the deployment changes later runs only, and sessions already in progress keep their starting values. A running session's cap can still be adjusted, but the change has to be made through the session itself.